"Why did it never say anything about the floor plan?" a developer at an architecture studio asks while rereading old test logs. His app called a remote tool that returned a drawing, yet Claude's replies showed no knowledge of what was in it.

The explanation lies in how the MCP connector on the Messages API used to handle images from tools on remote Model Context Protocol (MCP) servers. Before the beta change that Anthropic's Claude changelog announced on December 18, 2026, Claude couldn't see such an image. It received only a line of text saying that the tool had returned an image, so the drawing's contents never reached it. With the beta on, the connector passes the image itself to Claude. To switch it on, he sends `mcp-client-2026-11-21` as his only MCP beta header.